Say the customer behind profile `uprof_01HV9Z` should stop being billed through your app, whose client ID is `clid_01ABcDeFgHiJkLmNoPqRsTuV`. This cURL command does it, provided that `ANTHROPIC_AUTH_TOKEN` contains the access token of your operator service account:

```bash
curl https://api.anthropic.com/v1/user_profiles/uprof_01HV9Z/unlink \
  -H "authorization: Bearer $ANTHROPIC_AUTH_TOKEN" \
  -H "anthropic-version: 2026-10-21" \
  -H "anthropic-beta: user-profiles-search-2026-08-30" \
  -H "content-type: application/json" \
  -d '{"oauth_app_id": "clid_01ABcDeFgHiJkLmNoPqRsTuV"}'
```

Read `revoked_connection_ids` in the reply; nothing appears in it when the profile had no active connection. The call targets the Claude API's unlink endpoint for Linked billing, a part of Claude Platform OAuth, which is still a Beta Service.